**Finding the real error when a message fails**

Priya runs the help desk at a logistics firm. An employee writes, "Claude just says it failed," and attaches a screenshot with no useful text. The firm uses Claude Desktop on 3P connected to Claude Models on Google Cloud (Anthropic managed), which is the Claude API operated by Anthropic and billed through Google Cloud.

The first step is to get Google's own response. On the failed message, the employee clicks **View details**, which shows what Google returned. Priya asks for that text and troubleshoots from it. The same approach applies when the problem appears elsewhere: the error from **Test connection**, or the error shown while signing in, is the starting point. A response such as HTTP 403, HTTP 404 or `invalid_client` points to its own set of things to check.